**`scope_id` and the beta header it depends on**

`scope_id` is a Files API parameter that restricts a file list to the files of one Managed Agents session. It works under a Managed Agents beta header, which makes it a beta Files feature. In an Anthropic SDK, the call therefore goes through the beta Files namespace with that beta passed in. In Python and TypeScript, that means `client.beta.files` and `betas`.